**An unreachable `auth.claude.com` is safe only the first time**

Picture a refresh for a Linked billing customer (Claude Platform OAuth, in beta) whose answer drops after the request went out, followed by a resend that cannot connect at all. The resend carried nothing, but the earlier attempt might have replaced the refresh token, so Anthropic's Python sample leaves the stored tokens on hold and raises `RefreshOnHoldError`. Had the very first attempt failed to connect, the token would be untouched. In that case the sample restores the original tokens and lets `httpx2.ConnectError` or `httpx2.ConnectTimeout` propagate to the caller.